**Briefing: the Harness MCP Server plugin**

The Harness MCP Server is a plugin listed in the Claude marketplace at claude.com/marketplace/plugins/harness-mcp-server, where the page carries an "Add to Claude" link. Its stated purpose is to connect AI agents to Harness.

*Scope.* The listing names six areas of Harness that the connection covers:

- CI/CD, short for continuous integration and continuous delivery
- code repositories
- pull requests
- services
- environments
- feature flags

*How access works.* MCP stands for Model Context Protocol, a protocol through which a client application communicates with a server that offers it capabilities. According to its listing, the Harness MCP Server gives MCP-compatible clients access to Harness platform workflows. That access comes through consolidated tools, resources, and prompts. The description is written in terms of MCP-compatible clients in general, so the condition it sets on a client is compatibility with MCP.

*How it runs.* Two points in the listing concern running and packaging the server. The first is support for local stdio usage, where stdio means standard input and output, the channels over which a client and a server on the same machine exchange messages. The second is packaging: the server can be bundled as an MCPB extension, and that extension is Node-based. The listing presents bundling as something that can be done, alongside local stdio usage.